# Worked example: lowering Claude Code Review spend across three repositories

Priya is a Claude Ship admin. Her Claude organization runs Code Review, Claude's review of GitHub pull requests, on `docs-site`, `web-app` and `billing`. All three follow the organization's review level, which is Standard, the default that balances depth, speed and cost, and the **Code review** column of the **Repositories** table shows Every push for each. Spend grows with a higher level and with more frequent reviews, so she adjusts both in **Organization settings > Claude Ship** on claude.ai.

**Depth.** Priya selects Quick under **Review level** and confirms with **Change level**. Quick is a lighter pass, the fastest and the cheapest. No repository has its own level, so all three now use it. She then gives `billing` its own level of Deep, accepting the longest and costliest reviews in exchange for the most thorough pass. Both changes apply to reviews that start afterward.

**Timing.** She clicks **Edit** on the `docs-site` row and selects **Once after PR creation** under **Review runs**. The choice saves on selection, and the column now reads Once per PR. Pull requests there get a review when they are opened, reopened, or marked ready for review.

She leaves `web-app` and `billing` at **After every push**. Their pull requests change often, and a review on pushes to the branch catches new issues and auto-resolves threads once developers fix what was flagged.

| Repository | Level | Code review column |
| :- | :- | :- |
| `docs-site` | Quick | Once per PR |
| `web-app` | Quick | Every push |
| `billing` | Deep | Every push |

Automatic reviews in all three still skip drafts and pull requests from forks.